Brand.ai selected Claude after evaluating multiple AI models, citing its ability to understand and preserve authentic brand voice. Co-founder Michael Carter said, "From our first tests with Claude, we were struck by its thoughtful and nuanced communication." He added, "There was a distinctly human quality to its responses that set it apart from other models." These are brand.ai's own assessments as reported in Anthropic's case study, which names neither the Claude version tested nor the other models compared.